Someone reviewing a tool evaluation run may want to see which tools the agent picked, in what sequence and for what reason, what it passed into each one, what came back, and how all of that led to the answer. The evaluator system prompt in the Claude Cookbook tool evaluation notebook, published September 10, 2025 and run in Python on `claude-sonnet-4-6`, requires the agent to write out exactly this record, including the steps it took. The agent places that account inside `<summary>` tags.